**Our auth server has no `registration_endpoint`. Does that rule out using our MCP server as a Claude connector?**

It doesn't. A `registration_endpoint` (DCR) in the authorization server metadata is one of three ways to satisfy this part of the Claude connector checklist. The second is CIMD, which the metadata advertises with this field:

```json
"client_id_metadata_document_supported": true
```

The third is to use pre-registered credentials, in which case neither field is needed. If your setup has none of the three, it fails the discovery metadata check. The authorization server metadata is the JSON served at `/.well-known/oauth-authorization-server` or `/.well-known/openid-configuration`. Whichever option you choose, that metadata should also advertise `"code_challenge_methods_supported": ["S256"]`.